A developer building a document-review product for law offices copies each record of Anthropic staff access into his own database and hashes it nightly. The hashes show that his copy hasn't changed, but he would like a check that doesn't depend on the systems that served him the records.

Access Transparency on Claude Platform provides tamper-evident events for this. The capability records human views of covered content by Anthropic personnel in the Compliance API Activity Feed, and it also commits events to the organization's transparency log, which is in beta. That log is an append-only, signed record, and it can be verified independently of Anthropic's serving systems. Timing sets the scope: the commitment applies to each event recorded after the organization's transparency log is created. He should note when the log was created and rely on it for events recorded after that point.